An engineer at a furniture retailer inherits an older tunnel that links claude.ai to the inventory MCP server. Before running diagnostics, she notices the word Beta on the tunnel's page and wonders whether the usual checks are valid for it.

That marking identifies a research preview MCP tunnel. A tunnel in claude.ai is a research preview tunnel if its page shows a **Beta** badge or **Beta token**, or has no **Connect tokens** section. For such a tunnel, the Claude Enterprise instructions for checking the connection, testing with a tool call and finding a failed request apply only on release 3.0.0 or later.

Her first step is therefore to find out which release the install runs. On 3.0.0 or later she can go ahead. On an earlier release she follows the procedure for upgrading from research preview or contacts her Anthropic account team.